**Does a Sonnet or Opus model support catalog search?**

A developer running `claude-sonnet-4-6`, `claude-sonnet-5`, `claude-sonnet-5-5` or `claude-sonnet-5-6` on Claude Platform can have the model discover tools instead of loading them all up front. The same holds on the Opus side, from `claude-opus-4-5-20251101` through `claude-opus-4-6`, `claude-opus-4-7`, `claude-opus-4-8`, `claude-opus-5` and `claude-opus-5-5` to `claude-opus-5-6`. These eleven IDs are the Sonnet and Opus models listed for the tool search tool.